**Lint finishes, the build is still going, and users must hear about lint right away. What setup do I need?**

Claude can report on the lint call and then call `wait`, its tool for waiting on async results, for the build. That makes the report text before a tool call, which on some models comes back from the Claude API as a `thinking` block that is empty at the default `thinking.display`.

Give Claude a tool that sends the user a message. Declare it in `tools` on the first request, as you do with the wait tool. In the system prompt, tell Claude to use it for such reports and to reply in ordinary text when no call is running. This improves your chances without guaranteeing delivery, because Claude can still write text and then call `wait`.